An elementary art teacher wants to try AI on something that matters, but she keeps practicing on made-up tasks and opening a chat with no plan. Her real deadline is a family art night guide due in ten days.

Part I of the "End-to-end 4D workflow" exercise in Claude Academy's AI Fluency for K-12 Educators course sets her up properly. The 4D workflow combines Delegation, Description, Discernment, and Diligence. She picks a substantive, real task from her own work, due in the next week or two, that AI might genuinely help with, and the guide qualifies. In her own notes she writes what "done" looks like, which parts AI can help with, and which stay hers. Before starting, she confirms that she has stripped any student, staff, or personnel data and that she has picked an appropriate tool.